The first blog draft from Omar's cybersecurity webinar is accurate, but it isn't built like the article his team loved last spring, and he is unsure the angle is the best one. He has started rewriting it line by line.

Claude Cowork offers two quicker routes to a better draft. The first is to supply an example. Omar drops last spring's article into the working folder, the folder on his machine that Claude can access through the Claude desktop app, and Claude matches its structure and voice.

The second is to ask for options. He adds this phrase to his prompt:

```
draft three versions with different angles
```

From the three results he picks the one that works best, or mixes the best lines from each.